**What applies in a channel and Activity Feed events: what each one shows**

Reading what applies in a channel and checking the Claude Tag Activity Feed events are two debugging checks with different outputs. The read, made through the Claude Tag API, shows each setting in the Slack channel and where that setting comes from. The Activity Feed events show which settings a change touched. Choose the read for a question about a setting's origin, and the events for a question about a change. The Claude Tag API is in beta, for Claude Enterprise organizations only.